`has_more` tells a Compliance API client whether it has caught up with the Activity Feed, the record of organization events. The client walks pages forward with the `before_id` parameter and keeps requesting until a response arrives in which `has_more` is `false`. At that point it has reached the present. That final response also supplies `first_id`, which becomes the new cursor for the next incremental read.